**If one of my tools throws an exception halfway through, does the Cookbook's tool evaluation run crash?**

No. The agent loop in the Claude Cookbook "Tool evaluation" notebook (Python, September 10, 2025) wraps the tool call in `try`/`except` and turns the exception into text:

```python
except Exception as e:
    tool_response = f"Error executing tool {tool_name}: {str(e)}\n"
    tool_response += traceback.format_exc()
```

The string names the tool, gives the error message and adds the traceback from `traceback.format_exc()`. It goes back to the model as the tool result, in the same way a successful output would, and the loop makes its next API call. The model therefore receives the failure details, and the notebook's system prompt asks it to comment on such errors in its tool feedback.